Creating an article and getting articles use the same path in Zoom Virtual Agent's Knowledge Management API; only the HTTP method changes. To add one, send POST, and to fetch them, send GET, filling in the `{kbId}` path parameter either way:

```
POST /km/kbs/{kbId}/articles
GET  /km/kbs/{kbId}/articles
```

In the endpoint inventory of the Zoom plugin for Claude, the POST operation is named `CreateArticle` and the GET operation is named `GetArticles`.